Ask Claude, Anthropic's internal knowledge assistant, answers in minutes questions that previously required submitting tickets that took days to resolve, Anthropic reports. The company also says time to productivity for new hires improved significantly. Employees can now become effective contributors within their first week by accessing institutional knowledge instantly.